**Q: Does the failure setting in Inference hooks treat uploaded files the same way it treats prompts?**

Mostly, with two exceptions. In Claude Enterprise Inference hooks, **Mode** under **Failure handling** applies while your AI security server, which returns allow or deny verdicts, is unreachable or timing out. For a file, **Block the request** refuses it and **Allow the request** lets it proceed.

The first exception runs toward refusal: in some failures a file can be refused under either setting, even when file checks (a beta feature) are off. The second runs the other way. If Anthropic can't read whether your organization may use Inference hooks, a file proceeds unchecked under **Block the request**, and your size limit for files doesn't apply.